# Comparing Workspace Isolation for Custom Agent Skills Across Three Platforms

Suppose a software vendor lets each of its 400 customers upload their own Agent Skills, which are folders of instructions, scripts and resources that extend what Claude can do. Such a vendor is running a multitenant platform on the Skills API, and the recommended layout is one workspace per tenant. Custom Skills are isolated at the level of the workspace, so giving every customer a dedicated workspace keeps that customer's Skills strictly apart from everyone else's.

Whether the layout delivers that separation depends on what governs entry to a workspace, and on two cloud platforms the cloud provider's identity and access management (IAM) system does.

| Platform | How access to a workspace is decided | Consequence for tenant separation |
|---|---|---|
| Claude API | API keys with access to the workspace | Use keys scoped to the tenant's workspace |
| Claude Platform on AWS | AWS IAM | A policy can name an individual workspace and allow or deny access to it |
| Claude Models on Google Cloud (Anthropic managed) | Google Cloud IAM | A role covers all workspaces in the project |

The Google Cloud row needs the closest attention. Because an IAM role reaches every workspace inside the Google Cloud project, placing two tenants in two workspaces of the same project does not restrict who can read, use or manage their resources, custom Skills included. On both cloud platforms, the vendor should study the access model before depending on workspaces to keep tenants apart.

Capacity is the remaining question. An organization on Claude Platform gets up to 1,000 workspaces by default, so 400 tenants fit with room left over. If the vendor expects to pass 1,000 tenants, it has to contact its account team for more workspaces.